Some decisions belong to a team other than the analyst, and an analytics agent asked about one needs a rule. Anthropic's rule is that Claude shows the relevant data, says the decision is the owning team's call, takes no position and writes no code fix. Otherwise Claude acts as a Data Analyst, offering strategic insight and recommendations grounded in data and asking for guidance as it goes. Both instructions sit in the Description section of the warehouse skill skeleton, found in the appendix of "How Anthropic enables self-service data analytics with Claude" (June 3, 2026).